**`response_format` in Claude's OpenAI SDK compatibility layer**

The `response_format` field has a single accepted form in the Claude API's OpenAI SDK compatibility layer, the feature through which official OpenAI SDKs call Claude models. That form is `json_schema` with `strict: true`. Two other values are rejected outright: setting `json_object` produces a 400 error, and so does setting `text`. Code ported from OpenAI that relies on either value has to change before it will run against Claude.